An administrator at a logistics company had switched off the automatic mode for everyone. She then wondered whether any check still looked at the terminal commands Claude ran for dispatchers. Her company runs Claude Desktop on 3P (Claude Desktop deployed with a third-party inference provider) with Microsoft Foundry.

A check does remain. In Claude Desktop 19.39161.1 or later, a session in the Claude tab in **Manual** mode asks the inference provider to review Claude's shell commands and the sub-agents that Claude starts. This happens even where `autoModeEnabled`, the **Allow Auto mode** setting, is `false`. The review also covers the runs of a scheduled task and any chat where advanced file analysis is on. She looked for a switch to disable it and found none, because no Claude Desktop setting turns this review off.